**Q: Newbie here. All turns are failing on our self-hosted Claude Managed Agents server, and I've only stared at the server's logs. Is there anywhere else to look?**

Yes, if your model calls go through a model gateway, read the gateway's own log. Start by confirming the gateway's address and the credential used for it. Then search its log for signs that it refuses part of the request your server sends. If it does, the fix is on the gateway's side: have it meet the model gateway requirements for self-hosted Claude Managed Agents.

Watch for one refusal in particular. A gateway that refuses streamed calls causes every turn to fail while streaming is on.